**Sandboxing as a control on deletions in Claude Code**

Sandboxing in Claude Code has the operating system limit which paths Bash commands can write to. It applies whether or not Claude Code's critical-path check, the pre-run inspection of `rm` and `rmdir` commands aimed at protected directories, recognizes a given command. Sandboxing doesn't protect everything the check does, though: a command running inside the sandbox can still delete your working directory.